Farmers using an irrigation-planning agent built on the Claude API wait longer for a plan than the team would like. The agent consults a soil-sensor service and a forecast service between its reasoning steps. The test log has one line per run, with total seconds and total spend, and two developers disagree over whether to switch models.

That log cannot settle the question. In an agentic eval, totals per episode (one full run of a task) make a slow tool indistinguishable from a slow model.

A per-call breakdown can. The runner records tokens, cost and timing for every model call and every tool call, alongside the episode totals. Token counts come from the Claude API response's `usage` block, not from estimates. With those rows, the team can see whether the seconds accumulate in the sensor lookup, the forecast lookup or the model's turns.